**`rubric` in `user.define_outcome`**

`rubric` is the field of a Managed Agents `user.define_outcome` event (beta, Claude API) that says how to grade the outcome, meaning the thing the agent was asked to produce. It takes one of two forms: a file rubric, typed `BetaManagedAgentsFileRubric`, or a text rubric, typed `BetaManagedAgentsTextRubric`. File rubrics are currently resolved to their text content. Even so, a client that reads these events from `GET /v1/sessions/{session_id}/events` should handle both variants.